# Valid and invalid `name` values for Agent Skills

The `name` field in an Agent Skills `SKILL.md` frontmatter accepts values such as these, each made of lowercase words joined by a single hyphen:

```yaml
name: pdf-processing
```

```yaml
name: data-analysis
```

```yaml
name: code-review
```

Three values show what the format disallows. `PDF-Processing` is invalid because uppercase is not allowed. `-pdf` is invalid because a name cannot start with a hyphen. `pdf--processing` is invalid because consecutive hyphens are not allowed.